**Worked example: filling a template from an Excel file**

Suppose an analyst hands Claude a PowerPoint pitch deck template and an Excel workbook, with no company logo among the files. The request suits the pitch-deck skill of the pitch-agent plugin in Anthropic's anthropics/financial-services repository, which populates investment banking templates with data from source files such as Excel or CSV. Had the analyst wanted a presentation built from scratch, the skill would not apply.

Following the skill, Claude begins by copying the template to a backup named on the pattern `[filename]_backup.pptx`, a guard against corruption from direct XML editing or unexpected errors. It extracts data from the workbook, validates every number against the original, converts figures to the template's primary unit and currency, and notes calculations to verify.

Where a slide needs a table, Claude creates a real PowerPoint table object, since the skill never permits pipe- or tab-separated text. Arrows and shapes are also PowerPoint objects. For the absent logo, Claude flags "[LOGO NOT PROVIDED - please supply company logo]".

Now suppose a complex shape alignment problem remains after three validate-and-fix cycles. The skill stops the loop there, because such issues may need manual intervention in PowerPoint. Claude lists the issue with its slide number and description, explains what it attempted, and delivers the file with the disclaimer "The following issues could not be resolved automatically: [list]. Manual review required."

Even the slides that passed need another look. The skill validates with LibreOffice, which it says renders PowerPoint files inaccurately, catching structural issues but missing font substitution, subtle alignment shifts and gradient problems.